**Worked example: routing a Linux meeting bot in the Zoom plugin**

The partner-built Zoom plugin for Claude, found in Anthropic's knowledge-work-plugins repository, includes a Query Routing Playbook that its `zoom-general` skill uses to pick skills for a developer's request. The playbook demonstrates its rules on this query:

"Build a Linux bot that joins meetings, auto-creates meetings, streams transcript, and tracks lifecycle events."

Each of the four requirements points to a skill.

Auto-creating meetings is meeting provisioning, which calls for `zoom-rest-api`. The general rule behind this match sends API operations on meetings, users, recordings and reports to `zoom-rest-api`, the skill for server-side Zoom resource management.

Joining meetings calls for `zoom-meeting-sdk`, chosen here for runtime join/control.

Streaming the transcript calls for `zoom-rtms`. Live audio, video or transcript stream ingestion is always the signal for this skill, which the playbook calls the real-time media and transcript pipeline.

Tracking lifecycle events calls for `zoom-webhooks`, the skill for event callbacks received via HTTP and for event lifecycle notifications. The alternative event skill, `zoom-websockets`, provides persistent real-time event transport for developers who need a lower-latency event stream, and it does not appear in this chain.

With `zoom-general` and `zoom-oauth` placed at the front, the recommended chain has six skills in this order:

1. `zoom-general`
2. `zoom-oauth`
3. `zoom-rest-api`
4. `zoom-meeting-sdk`
5. `zoom-rtms`
6. `zoom-webhooks`